**scvi-tools skill**

The scvi-tools skill in Anthropic's Bio-Research plugin is a deep learning toolkit for single-cell omics. It covers eight models: scVI, scANVI, totalVI, PeakVI, MultiVI, DestVI, veloVI and sysVI. These models are used for integration, batch correction, label transfer and multi-modal analysis. The skill is one of the plugin's five analysis workflows for life science researchers.